The served-version check in the Claude Enterprise Plugins API compares the plugin's `served_version_id` with the `id` returned by a version upload. It matters even for unpinned plugins, because an upload is occasionally stored unserved, for instance while a version saved in claude.ai waits for its scan. In the Anthropic Python SDK, after an upload that returned `version`:

```python
plugin = client.organization.plugins.retrieve("plugin_01Hq3vX8kZcN2mB7pR4tY9wL")
is_served = plugin.served_version_id == version.id
```

Setting `served_version_id` to the new ID serves it but also pins the plugin, and a pin cannot be removed.